# Questions and Answers: Whose Words Go on the Record?

The supplier-bid contract in Anthropic's claude-for-manufacturing plugin governs two records written by the `supplier-quote-request` skill: the supplier bid, and the selection record that notes the buyer's choice. Several of its rules keep the skill from supplying words or numbers that a person did not state.

**Can the skill write a justification for the buyer?**
No. `buyer_reason` in the selection record is optional, either a string or null, and contains what the buyer said, verbatim. The contract's note on the field reads "Never written for them."

**What happens if the buyer does not say who made the decision?**
The skill asks. `decided_by` is a required field, so it is not left blank, and the name is stored as the buyer gave it.

**Which date wins when the buyer and the session clock disagree?**
The buyer's date. `decided_at` is a required timestamp with time zone, recording when the buyer stated the decision in the conversation. In a conflict with the clock, the record takes the date the buyer gave and marks the time not known.

**Does the skill work out a unit price from a lot price?**
Not on the bid record. A supplier who quotes a lot gets a null unit price, with the original wording kept in `as_quoted`, as in this excerpt from the contract's sample data:

```yaml
  - quantity: 200
    uom: each
    unit_price: null
    as_quoted: "$410 for 200"
```

Dividing the lot price by the quantity is the buyer's normalisation, which the mandated response format is meant to avoid. The comparison may show the quotient with the label *derived from a lot price, not quoted*. Ranking never uses it.